**Why Anthropic calls the `brand-guidelines` skill strong**

The `brand-guidelines` skill, which applies Anthropic's brand colors and typography, gets a short assessment in Anthropic's November 19, 2025 article "How to create Skills." The article says it is strong because it "provides precise, actionable information Claude doesn't inherently have (exact hex codes, font names, size thresholds) with a clear description that tells Claude both what it does and when to trigger it."